`body_html` is the Shopify product field from which the social-content-engine skill, in Anthropic's small-business plugin, derives a post's benefit line, the line drawn from the product's description. The field's content carries HTML markup, so the skill attaches a condition to its use: "strip tags, never paste raw HTML". Claude is told to work from the cleaned text and keep the markup out of the post.